Claude Sonnet 5.5 is a model in Anthropic's Claude 5.5 family. Anthropic describes it as joining Claude Opus 5.5 on the Claude Platform "as a faster, lower-cost complement." That description opens the listing for Anthropic's on-demand webinar "Building with the Claude 5.5 Family," which goes on to address which tasks to run on Opus 5.5 and which to run on Sonnet 5.5.